`ZOOM_VERIFICATION_TOKEN` is a legacy-only `.env` key in the Team Chat environment variable reference of the partner-built Zoom plugin, found in Anthropic's knowledge-work-plugins repository. It serves the legacy verification path, and its value sits in Zoom Marketplace's legacy fields for older apps. The reference adds a note against favoring it: "Prefer secret-token signature verification over legacy verification token."

```
ZOOM_VERIFICATION_TOKEN
```